# Code review: a placeholder in a Claude Code project skill

A pull request adds a project skill for Claude Code at `.claude/skills/deploy/SKILL.md`. The folder name becomes the command, so the team will type `/deploy`. The file opens with this YAML frontmatter, the block of metadata fields above the skill's instructions:

```yaml
---
description: Deploy <branch> to the staging environment
when_to_use: When someone asks to ship <branch> to staging
---
```

**Comment 1: neither field will display as written.** Claude Code shows `<` as `&lt;` and `>` as `&gt;` in both `description` and `when_to_use`. A reader would see `&lt;branch&gt;` where the author meant a placeholder.

**Comment 2: use square brackets inside these fields.** Text such as `[branch]` appears exactly as typed:

```yaml
---
description: Deploy [branch] to the staging environment
when_to_use: When someone asks to ship [branch] to staging
---
```

**Comment 3: the angle-bracket form can live on its own line.** Adding `argument-hint: <branch>` to the frontmatter and removing the placeholder from the two fields puts it after the command name. If this skill is also going to be uploaded to claude.ai or the Skills API, confirm that `argument-hint` is accepted there before taking that route.

**Comment 4: note where the skill will load.** Committing `.claude/skills/` to version control is how project skills are shared. Project skills committed to a repository also load when that repository is used in a Claude Tag channel, so merging this file makes `deploy` load there as well.